`TTL_1H`, written in full as `CacheControlEphemeral.Ttl.TTL_1H`, requests a one-hour time to live for prompt caching in the Claude Java SDK. To apply it to a long system prompt, set it on the cache control of a `TextBlockParam` and pass that block to `.systemOfTextBlockParams(...)`. The `.ttl(...)` call can be left out, and it accepts `TTL_5M` as well.

```java
.systemOfTextBlockParams(List.of(
    TextBlockParam.builder()
        .text(longSystemPrompt)
        .cacheControl(CacheControlEphemeral.builder()
            .ttl(CacheControlEphemeral.Ttl.TTL_1H)
            .build())
        .build()))
```